A small legal team at a distributor keeps opening full files for trivial unpaid invoices, and it once sent a demand before telling its insurer. Both problems map to what the litigation-legal plugin in Anthropic's claude-for-legal repository asks during setup. Although the `/cold-start-interview` skill leaves a letter's tone, time limits, marking and signer to be set per matter, its in-house path captures two demand-related items at the practice level. The first is insurance-tender timing: who is notified and when, before a letter is sent. The second is the materiality threshold for matter creation, stated as "below $X, record only; above, create a matter". The team supplies its own dollar figure for that line.